Rosa directs a community literacy nonprofit, and she has noticed staff drafting newsletters and summarizing meeting notes with chatbots. Nobody has written down any rules, and the generic templates she found online say nothing about her organization's mission or the people it serves.

Claude Academy has a use case for this, called "Generate an AI policy," estimated at 15 minutes. It shows how a nonprofit can use Claude to create an organization-specific AI usage policy that covers data privacy, appropriate use cases, staff guidelines and ethical considerations, tailored to the mission and to the need to protect beneficiaries. Rosa describes the task to Claude, uploads the organization's existing policies as context, reviews what Claude creates, and refines it with follow-up prompts. Legal compliance varies significantly by location, so she has legal counsel review the policy before the board adopts it.